# Retrieval Tools and Analysis Tools in the Remesh Connector Compared

The Remesh connector for Claude links a workspace on Remesh, a platform for structured research conversations, to Claude. Under the heading "Analyze and synthesize," its marketplace listing says that users can explore results along four lines: topics, sentiment, poll statistics, and audience segments. Users can also pull verbatim responses, meaning participants' exact words, together with findings from one study or from many, into summaries, briefs, and reports. The listing describes those documents as "grounded in what participants actually said."

Judged by their names, the tools relevant to this work fall into two groups.

**Retrieving content and data.** These names point to the conversation itself and its parts:

- `get_conversation`
- `get_conversation_messages`
- `get_message`
- `get_conversation_meta_stats`
- `get_basic_question_info`
- `get_basic_segment_info`
- `export_conversation_data`

**Analyzing results.** These names point to statistics, insights, and results:

- `get_analysis_result`
- `get_correlation_matrix`
- `get_crosstab_participant_stats`
- `get_quantitative_stats`
- `get_relevant_insights`
- `get_relevant_responses_and_poll_results`

The first group has seven tools and the second has six. Names in the first group mostly identify an object, such as a conversation, a message, a question, or a segment. Names in the second group mostly identify an analytical output, such as a correlation matrix or crosstab statistics. One retrieval tool, `export_conversation_data`, is the only name in either group that does not start with `get_`, and two analysis tools share the word "relevant."